A power user who sends 200-800 Claude Code prompts every 5 hours fits the $200/month Claude Max 20x plan, while a heavy user at 50-200 prompts per 5 hours fits the $100/month Claude Max 5x plan. An individual developer who mainly wants predictable spending fits Claude Pro, priced at $20/month with 1x usage limits. These pairings, along with a footnote that subscription plans may offer annual discounts, come from the cost comparison table in Kashyap Coimbatore Murali's Claude Code ROI guide, published as `claude_code_roi_full.md` in the anthropics/claude-code-monitoring-guide repository on GitHub.